The amount of a fallback credit is set by three rules. Fallback credit is the Claude Platform beta that discounts the retry of a refused request on another model, the fallback model. First, the amount is measured on the prompt as the fallback model counts its tokens. Second, it is capped: it never exceeds what the refused request read from its cache. Third, the credit values the cache at the 5-minute cache write price.